**Clearing leftover blocks from an unfinished Claude turn**

A turn that stopped early can leave loose ends: a server tool call or MCP tool call that never got its result, or connector text with neither a tool call nor a `fallback` block after it. Take these out before you send a `user` message asking Claude to continue without a token. Skipped calls are exempt from this removal. Under Resumable Messages (Claude Platform beta, header `resumption-2026-10-08`), the block types to check are `server_tool_use`, `mcp_tool_use` and `connector_text`.